A Claude Enterprise organization on a usage-based plan can require that every response Claude generates for it be processed on servers located in the United States. That model processing is called inference, and the setting that confines it to the US is named US-only inference. The restriction concerns only where Claude's models handle requests. Data storage location and the infrastructure of connected third-party services are separate matters that the setting leaves untouched.